**Q: One of my users had a long chat with our agent last Tuesday. She wants to go back to the middle of it and try a different approach, but she's worried about wrecking the original. Can the Claude Agent SDK handle that?**

Yes, this is what forking is for. A session, meaning a conversation the Claude Agent SDK has stored on disk, can be forked at any point. Your app then resumes the fork as a live `query()` call, so the user carries on talking to the agent in the new direction. The original conversation is not lost. Forking belongs to the session management functions that landed in the Python package `claude-agent-sdk` v0.1.51.